The last developer who understands a university's student records system retires in the spring. The IT manager has searched for manuals and found none, and she fears that what the system does, and how, will leave with him.

Anthropic lists "Documentation generation" among the ways teams use Claude Code on its code modernization page. The company says teams create modern documentation from undocumented legacy code, "capturing institutional knowledge before it's lost." Legacy code is older software still in service, and institutional knowledge is the understanding an organization has built up, often held by a few people. The starting material in Anthropic's description is the undocumented code itself, so the missing manuals are the very gap being addressed. For the manager, that means using Claude Code on the records system to produce written documentation ahead of the retirement.